A Claude Platform OAuth app is a product's registration with Anthropic, used for beta features in which people approve the product's requests with their Claude account, such as Signing in with Claude and Linked billing. It is not required for every use of Claude. A developer who calls Claude for their own product, using their own organization's credentials, does not need an OAuth app.